**Q: Old Sonnet 3.7 code, starts the assistant's reply for it, sets `temperature`. Target is Claude Sonnet 5.6. Which steps apply?**

Follow the Claude Sonnet 4 migration steps, which also cover earlier Sonnet models such as Claude Sonnet 3.7. The main changes from Claude Sonnet 4.5 are the same.

Both of your habits return errors on Claude Sonnet 5.6. Starting the reply is prefill (ending `messages` with an assistant turn), and `temperature` is a sampling parameter, like `top_p` and `top_k`. Thinking budgets and forced tool use also return errors. Thinking is always on in Claude Sonnet 5.6, even when a Messages API request doesn't ask for it. Compared with Claude Sonnet 4.5 or Claude Sonnet 4, the price per token is lower, but the same text produces about 30 percent more tokens.